**Medicare Part B Coverage Data in Claude: What the CMS Coverage Connector Is**

The CMS Coverage connector links Claude to the Medicare Coverage Database, which is maintained by the Centers for Medicare & Medicaid Services (CMS). With it, Claude can search and retrieve National Coverage Determinations (NCDs, the official nationwide policies), Local Coverage Determinations (LCDs, the regional policies), billing articles and coverage policy updates. The integration relies on Claude's ability to use remote connectors.

*What the policies decide.* The documents in scope are Medicare Part B coverage policies. They determine whether Medicare will pay for something, and under what circumstances. Across the United States, they apply to:

- medical services
- procedures
- durable medical equipment (DME)
- laboratory tests
- injectable drugs administered in medical settings

Users can look these policies up, read them and monitor them for changes.

*Where the boundary lies.* Part B is the entire scope of the connector. Medicare Part D prescription drug formularies are not included, and neither is Part A inpatient hospital coverage. A question about an injectable drug given in a medical setting fits the connector, while a question about a Part D formulary does not.

*Where the data comes from.* The connector talks to the CMS Coverage API v1. Through that API it pulls structured data directly from CMS's official repository: policy documents, contractor information, billing codes, medical necessity criteria and revision histories.

*Licensing.* Some of the returned data may be governed by third-party license agreements. Anyone who connects to the server agrees to abide by whichever of those agreements apply.